**I'd like to estimate list cost by hand before choosing a cap. What rates does Managed Agents use?**

Claude Managed Agents (beta) compares a session budget against list cost, a running dollar total with three parts:

- Model tokens, priced at the list price of each model that served them
- Web searches, at $10 USD per 1,000 searches
- Session running time, at $0.08 USD per hour

As a worked example, a session that performs 30 web searches and runs for two hours accrues $0.30 for searches and $0.16 for running time. That is $0.46 before any tokens are counted. Add your token estimate at the relevant model's list price to get the figure that the budget will see.